One day, one model, batch traffic only, shown per hour: a Claude Console admin gets that view for January 15, 2025 with this cURL request.

```bash
curl "https://api.anthropic.com/v1/organizations/usage_report/messages?\
starting_at=2025-01-15T00:00:00Z&\
ending_at=2025-01-15T23:59:59Z&\
models[]=claude-opus-5-6&\
service_tiers[]=batch&\
context_window[]=0-200k&\
bucket_width=1h" \
  -H "anthropic-version: 2026-10-21" \
  -H "x-api-key: $ANTHROPIC_ADMIN_KEY"
```

The timestamps bound the day and `bucket_width=1h` makes it hourly. `models[]`, `service_tiers[]` and `context_window[]` do the filtering on this legacy Usage and Cost API endpoint.